**Keeping a credential's value out of claude.ai**

An organization that runs the self-hosted Agent Proxy for Claude Code may prefer that a token stay with the proxy instead of being saved in claude.ai. This is possible, though not required. The value is stored where the proxy can read it, the proxy's secrets file gets an entry that says where to find it, and claude.ai saves nothing but a pointer of the form `secret:<id>`, with the entry's id after the colon. Such a pointer is called a secret reference.